**From your own data to Claude's words**

A screen that has always displayed only your own data is going to start displaying what Claude produces. Elsewhere, people will soon be able to prompt for edits or additions to a result. Both plans change what customers can see or ask for, so each one requires a check before it's made. That check is classifying the offering on Claude Platform again as promptable (open-ended instructions and output) or non-promptable (one or both reliably limited).